If Anthropic cannot obtain the key that signed your JWT, the Workload Identity Federation exchange ends in `401 authentication_error`. The key set fetch may have failed, the set may be stale, or it may lack the signing key. When Anthropic fetches the JSON Web Key Set (JWKS) from an endpoint, as in `discovery` and `explicit_url` modes, make sure that endpoint can be reached on port 443. When the keys are stored on the issuer itself, add the rotated keys there; that arrangement is `inline` mode.